**Both `tool_use` and `pause_turn` seem to mean "not finished, tools involved." Can one branch handle both?**

Give them separate branches, since the Claude Messages API uses them for different events.

`pause_turn` comes from the server-side sampling loop. While running server tools such as web search, that loop stops once it reaches its iteration limit, which defaults to 10 iterations for each request. You continue by sending the assistant content back, with no user message after it.

`tool_use` is what you get whenever Claude stops to call a tool that your own code runs. That case never produces `pause_turn`. You run the tool and return its result in a user message.

Requests that enable Resumable Messages (beta) follow that feature's steps for both values.